**`MessageContentParam`: the shared new name in the Claude API C# and Java SDKs**

`MessageContentParam` names the message content class in both C# v13 and Java v3.

| SDK | Old name | New name |
| --- | --- | --- |
| C# v13 | `MessageParamContent` | `MessageContentParam` |
| C# v13, beta | `BetaMessageParamContent` | `BetaMessageContentParam` |
| Java v3 | nested `MessageParam.Content` | top-level `MessageContentParam` |

Java's beta class adds a `Beta` prefix. Java v3 also renames members of the class: `BlockParams` (`BetaContentBlockParams` in beta) turns into `ContentBlockParams` in `ofBlockParams`, `blockParams()`, `isBlockParams()`, `asBlockParams()`, and the visitor's `visitBlockParams`.